**Zoom healthcare consult app, Android. Anything to enforce besides the UI plan?**

Two things: strict permission handling and strict foreground-service handling. The partner-built Zoom plugin for Claude, in the anthropics/knowledge-work-plugins repository, puts it this way in the branded healthcare consult scenario of its Android Meeting SDK skill: "Enforce strict permission and foreground-service handling." That instruction sits beside the scenario's UI advice, which is to begin with the default UI for reliability and phase in custom UI for constrained controls and guided workflows. Of the skill's three high-level Android scenarios, the healthcare consult is the only one that lists this requirement.